# ARIA: A Timeline from Team Formation to Next Steps

ARIA (Adaptive Runtime Intelligence) is an AI system that continuously watches factory machines and generates custom diagnostics and repair plans when trouble appears. It won the Best Use of Claude Managed Agents prize at Anthropic's virtual Built with Opus 4.7 hackathon. The sequence below follows Anthropic's account of June 15, 2026.

**Team formation.** Idriss Benguezzou, a French industrial-software engineer, and Adam Hnaien, a self-taught engineering student, met in the hackathon's teammate-finding Discord channel. Benguezzou had been mapping out the idea and most of its architecture for a while.

**Second day.** The pair spent the whole day planning on a GitHub Project board, scoping every milestone, issue and acceptance criterion before writing any code.

**Rest of the week.** They built the product on Claude Managed Agents, using agent infrastructure hosted by Anthropic. Hnaien called that choice "the difference between shipping ARIA in five days and shipping ARIA in five weeks."

**After the results were announced.** Companies working on exactly the problem that ARIA addresses reached out about the project.

**Plans as of June 15, 2026.** The two builders described separate next steps. Benguezzou was going to fold three parts of ARIA into his own industrial IoT platform: the agent architecture, the KB (knowledge base) schema and the signal pipeline. His credits were to go toward more building and experimentation. Hnaien's plan was to keep exploring opportunities in industrial agentic AI, with the API credits supporting continued building and experimenting. Both sets of plans were stated as intentions at that date.